**`$message->content[0]->text` used to give me Claude's reply, and now it throws on Claude Opus 5.6. What is sitting in front of my answer?**

A thinking block. When a response from the Anthropic PHP SDK includes extended thinking, one or more `ThinkingBlock` objects come before the `TextBlock` in `$message->content`, so index 0 is not the answer. Loop over the blocks and check each one:

```php
use Anthropic\Messages\ThinkingBlock;

foreach ($message->content as $block) {
    if ($block instanceof ThinkingBlock) {
        echo "Thinking:\n{$block->thinking}\n\n";
    } elseif ($block->type === 'text') {
        echo "Answer: {$block->text}\n";
    }
}
```

Reasoning lives in `$block->thinking` and the reply in `$block->text`. On Claude Opus 5.6 the thinking text is empty unless the request set `'display' => 'summarized'` inside `thinking:`.